One very chatty customer of a moving-company booking assistant set off the alarm forty times in an afternoon, although only a single chat was affected. The threshold was based on how many mismatch records arrived.

The assistant runs Claude Sonnet 5.5 on the Claude API, where preserved thinking ties every `thinking` block to the conversation before it. One edit to an earlier turn invalidates every block after it, and the same stale block fails again on each later request that replays it. A raw count therefore overstates the damage.

The production alert should fire on the first `prefix_binding_mismatch` entry in each conversation and ignore the total. The developer keys the alert by conversation, raises it once when the first entry appears, and leaves the repeats in the log. Each alert then stands for one conversation that broke.